The Claude prompt cache, which stores the computational work done on a request's input so that later requests can reuse it, has a short lifespan. According to the Claude Academy course "Claude with Google Cloud's Vertex AI", it lives for only 5 minutes. The course lists this as one of the limitations of prompt caching, alongside the requirement that repeated content match exactly.